**Three workloads on my list: a backfill over last year's records, a monthly scheduled report, and a live search assistant. Which ones belong in Claude API batches?**

The backfill and the scheduled report fit; the search assistant does not. Batch processing on the Claude API is meant for unattended work such as evaluation runs, backfills and scheduled jobs, where nobody is waiting on the reply. Results come back asynchronously within a 24-hour window. That window is an expiry, not an SLA, so it is no promise about when a given answer will arrive. A person typing into your search assistant needs a reply right away, so keep that traffic, and any other user-facing work, on synchronous requests.